**What should I inventory before I route self-hosted Claude Managed Agents sandboxes through `cma-egress`?**

Two things: the hosts that your agents use, and how your sandbox image starts its worker.

Once the egress gateway (the `cma-egress` proxy) is on, sandboxes have no other path to the internet, and the gateway connects only to hosts named in the server's `egress.allowed_hostnames` setting. Write down every host that your agents' commands download from, as well as the APIs that they call. Each entry is an exact public hostname such as `api.github.com`. Wildcards aren't accepted, so every subdomain needs its own entry.

Then check the image. If you built your own sandbox image, it must start the worker through `cma-with-egress`.